**Directory skills in Claude: what the off toggle does**

A directory skill is one that you installed from your organization's directory on a Claude Team or Enterprise plan. Skills give Claude specialized knowledge and workflows. Toggling a directory skill off removes it from your sidebar. The skill remains in the directory after that, so you can re-enable it later when you want Claude to use it again.